**Limiting how long an agent runs and which tools it uses**

Two limits on an agent are set when calling `query()` in the Claude Agent SDK for TypeScript: how many conversation turns it may take, and which tools it can use. The cap on turns, which the Hello World example states as 100 by default, is controlled by `maxTurns`. The list of usable tools is an array of tool names given as `allowedTools`. Both belong in `options`:

```typescript
options: {
  allowedTools: ["Glob", "Grep", "Read"],
  maxTurns: 20
}
```